`/pdf-viewer:open`, a command of the PDF Viewer plugin in Anthropic's anthropics/knowledge-work-plugins repository, does not stop once the PDF is displayed. It tells Claude to offer next steps that depend on the type of document:

- Contract or report: "Want me to highlight key sections or add review notes?"
- Form: "This has fillable fields — shall I help you fill it?"
- Academic paper: "Shall I walk through and annotate the key findings?"